**We already have a connector for our data warehouse in Claude Tag. I'd like a second credential for it that just one channel uses. Will adding it switch it on everywhere like the first one did?**

It won't. For a connector already on the **Claude's connectors** tab, open the connector's page and select **Add credential** from the **⋮** menu at the top. The new credential is off everywhere until you pick it in a channel's row under **Assign access**. If the Slack channel you want isn't listed there, select **Add place** to add it. Only the first credential for a service added on that tab applies in all of Slack on save.